For a fund's private holdings, the valuation committee can receive comparables and a memo that agents have put together. Anthropic's guide "The AI investment firm" describes this step while explaining how a firm checks its administrator's net asset value (NAV). The set of materials that the agents assemble for the committee is called the valuation support pack.